**Q: Claude sent my browser handler a `scroll` call with `scroll_amount` 5. That's five pixels, right? It seems far too small.**

The unit is scroll-wheel notches, not pixels. In the browser use tool (`browser_toolset_20260801` on the Claude API), `scroll_amount` is optional, runs from 1 to 10, and defaults to 3. The `scroll` member also takes `target`, a `CoordinateTarget` giving the viewport position to scroll at, and `scroll_direction`, one of `"up"`, `"down"`, `"left"`, or `"right"`. The API doesn't enforce the bounds, so check them in your code.

When the goal is to reach a specific element, a different member applies: `scroll_to` takes a `RefTarget`, which points to a referenced element, and scrolls that element into view.